**When does an extra entry under Certificates on an MCP tunnel count as a possible compromise?**

It counts when nobody can account for it. If a certificate authority (CA) under **Certificates** on your Claude Enterprise MCP tunnel's page has no explanation, follow the procedure for responding to a compromised tunnel. Do so even if an Owner has already revoked the CA, because revocation alone isn't sufficient.

A lost CA is treated differently. One entry for a CA that an install lost is considered accounted for. The exception is a lost CA whose key could be exposed: that entry isn't accounted for, so the compromise response applies to it. If the tunnel is a research preview tunnel, these instructions hold only on release 3.0.0 or later.